**Q: What counts as Phase 2, and roughly how many patients are involved, going by the protocol template in anthropics/healthcare?**

The clinical trial protocol template in Anthropic's anthropics/healthcare repository quotes the definition from 21 CFR 312.21 (CFR is the Code of Federal Regulations) in a footnote. Under that text, Phase 2 includes the controlled clinical studies conducted to evaluate a drug's effectiveness for a particular indication or indications in patients with the disease or condition under study, and to determine the common short-term side effects and risks associated with the drug. Such studies are typically well controlled, closely monitored and conducted in a relatively small number of patients, "usually involving no more than several hundred subjects."